Forgetting a beta header causes a specific rejection in the Claude API. If a request carries `thinking.block_binding` while the `thinking-binding-controls-2026-08-01` header is absent, it fails with status 400 and type `invalid_request_error`. Supplying the header, enabling thinking, or deleting the field are the ways to resolve it. The error is recognizable by the last words of its message: `block_binding: Extra inputs are not permitted`.